`autoModeRules` tells Auto mode in Cowork and Code what an organization trusts and what to block or allow. Claude Desktop v6.28899.2 added the key for third-party (3P) deployments on 2026-11-19. A model applies the rules, so a block isn't guaranteed. Each list should start with `$defaults` if the built-in rules are to be kept. A malformed value turns Auto mode off until someone fixes it.